Setting `confirm` to `null` in the TypeScript browser toolset (beta, Anthropic's TypeScript SDK) has two effects. First, the constructor doesn't raise the configuration error that normally follows from enabling `javascript_exec` or `file_upload` without an approval callable. Second, the SDK refuses every call to any member, meaning any browser action Claude tries, including `navigate` and `left_click`. Here `MyBrowser` is your driver class and `backend` is what you construct it with.

```typescript
const browser = new MyBrowser(backend, {
  configs: { javascript_exec: { enabled: true } },
  confirm: null // constructs, but every call is refused
});
```